**Q: Am I right that WeInc's Instant Website plugin won't put anything online until I've approved it? I'd hate for a half-finished page to go public.**

That's right. Instant Website by WeInc shows you a private preview of the site straight away in the chat with Claude, and nothing goes public until you say yes. After you approve it, WeInc's listing in the Claude marketplace says the site is live on its own weinc.app address within seconds, and it puts the figure at under 9 seconds. Claude then tells you how long the publishing took.